**Sana from Workday: a plugin in the Claude marketplace**

Sana from Workday is a plugin listed in the Claude marketplace at claude.com/marketplace/plugins/workday. Its tagline is "Bring Workday agents, data, and actions into Claude," and it works as a connector between Claude and Sana, so that a person working in Claude can reach Workday.

The three nouns in the tagline match what the connector does. The agents are Sana and any other agents that have been enabled. The data is worker and organization information, limited to what each person is allowed to see. The actions are the supported actions that those agents can then complete in Workday. The listing gives these steps in order: an enabled agent uses the information open to that person, and it then carries out a supported action. Both halves carry a limit, since the information is bounded per person and the actions are bounded to the supported set.

The connector lists four tools:

- `get_workday_plugin_run_status`
- `send_a2ui_action_to_workday_plugin`
- `send_action_to_workday_plugin`
- `send_query_to_workday_plugin`

Three of the names begin with `send_` and end with `_to_workday_plugin`, and they differ in the middle term: `a2ui_action`, `action` and `query`. The remaining name, `get_workday_plugin_run_status`, is the only one that begins with `get_`.

The capabilities that a given organization receives through Sana from Workday depend on that organization's entitlements and configuration.